Before launching a tool that turns sports match reports into score records, an engineer lists her open questions about the JSON description of each record. Can it use every keyword her validator accepts? Does the order of the fields matter? What happens to it once it is sent?

Her tool calls `claude-haiku-5-5` with structured outputs, the Claude Platform feature that makes a response follow a JSON schema passed in `output_config.format`. Each question matches a topic in the structured outputs schema rules. The rules state which JSON Schema features are supported, they address property order, and they cover schema compilation. Complexity limits are the fourth topic.

The keyword question carries a direct consequence, because an unsupported feature makes the request return a 400 error. She removes such features, drops any keyword that isn't part of JSON Schema, and sets `additionalProperties` to `false` on every object.